`if (todo.author)` is the guard that the TypeScript TODO tracking example of the Claude Agent SDK places before printing who added a comment. In that example's output schema, `author` and `date` are optional, and the agent omits optional fields it cannot fill, so code reading structured output tests for them first. The Python equivalent is `if "author" in todo:`. Below, `data` holds the result message's `structured_output`.

```typescript
data.todos.forEach((todo) => {
  console.log(`${todo.file}:${todo.line} - ${todo.text}`);
  if (todo.author) {
    console.log(`  Added by ${todo.author} on ${todo.date}`);
  }
});
```